**Three ways a cookbook's ending falls short**

Readers finishing a Claude cookbook notebook should receive actionable guidance on applying its lessons to their own specific context. An ending misses that goal if it never maps back to the learning objectives the notebook stated, if it merely restates what the notebook did and offers no guidance, or if it is a generic summary. Those three failures are the conclusion anti-patterns that Claude is told to flag under the cookbook-audit skill in the anthropics/claude-cookbooks GitHub repository.